The office administrator of a landscaping firm has been handed three questions by the owner: whom the firm sends money to, which company cards exist, and what bills to customers are on file. The firm keeps its finances in Mercury, and the administrator would like to work through the questions in Claude.

Each topic has matching tools in the Mercury plugin for Claude, which connects a Mercury account to Claude. For recipients, the plugin includes `getRecipients` and `getRecipient`. Cards and credit are covered by four tools: `listCards`, `getCard`, `getAccountCards` and `listCredit`. Invoices have two, `listInvoices` and `getInvoice`.

Before passing answers to the owner, the administrator reviews them, as the Mercury listing requests; it notes that AI-generated responses may vary and are not guaranteed.